**So every chat moved to the new session-counting rule in the Claude Enterprise Analytics API on Nov 20, 2026, correct?**

No. Nov 20, 2026 is when Anthropic announced the change, and the new rule reaches chats gradually. Existing chats can switch later than new ones, and each chat keeps the old rule until it switches. A chat that hasn't switched still counts as a session after it moved into a Cowork cloud sandbox where Claude runs code, including on later days. A chat in Chat and Cowork unified that has switched counts as a session from the first time each UTC day that Claude successfully runs a Bash command or creates or edits a file in it, until that day ends.